**A C# setup step for a gym app fails twice**

A gym-membership app has a C# setup routine that its agent runs inside a `limited` cloud sandbox on Claude Managed Agents (beta, header `managed-agents-2026-04-01`). The routine stores an OAuth login for an MCP server, refresh details included, then asks the API to check that login. The first step returns 403 and the check returns 400.

Both errors come from restrictions that are already in force, ahead of the staged rollout that starts December 14, 2026. Creating or updating an `mcp_oauth` vault credential that includes a `refresh` block (named `Refresh` in the C# and Go SDKs) fails with 403 for a key from any organization. Validating an `mcp_oauth` vault credential fails with 400 for the session's organization's key, and with 400 or 403 for another organization's key. A different key fixes neither step. The developer needs to move both calls out of the sandbox.